Three kinds of activity in a Claude Code session stay unconfined even after an administrator turns on `sandbox.enabled`. Hook scripts are the first and local MCP servers are the second, and those two are controlled through their own settings, such as `allowManagedHooksOnly` and `allowedMcpServers` in managed settings. The third is a command that the engineer enters at the `!` prompt, which can run with ordinary terminal access. These exceptions mark the boundary of the sandbox, whose scope is limited to shell commands executed by Claude.